**I've been pasting Claude's replies into a spreadsheet, one column per prompt version, so I can eyeball the differences. Surely there's a less clumsy way?**

The Developer Console added a feature for that job on July 9, 2024, called output comparison mode. It let developers compare the outputs from different prompts side by side, which is the layout your spreadsheet columns are recreating by hand. With a short version and a detailed version of a summarization prompt, for instance, the mode placed the two outputs next to each other in the Console. Released on the same date was automatic test case generation, in which Claude produced test cases for your prompts.